**Blocking files that end in `-draft.docx` and exceed a size cap**

*Experienced with upload filters, new to Inference hooks. Any traps in the file frame's metadata?*

Several. File frames (Claude Enterprise only; file checks are in beta) give your AI security server these fields in `file`:

- `file_name` is what the caller gave, or a name the upload route substituted. Long names can be cut, usually keeping the extension, so `-draft` sits exactly where characters are unreliable.
- `size_bytes` may be caller-reported, and it's `null` when Anthropic doesn't know the size while sending the frame. Handle `null` before comparing with your cap.
- `media_type` is best effort: taken from the bytes where possible, otherwise the caller's claimed type, and `application/octet-stream` when neither gives one.